**Decision guide: keep, rerun, fix or revert a fold**

After a subagent has been folded into the main agent (turned into a skill and tools, with its route removed) and the eval has been run, Anthropic's single-agent-loop-kit sorts the result into four cases. Each case yields a recommendation only. The person decides.

**Did the score hold?** Recommend keeping the fold. After the person agrees, delete the subagent along with its prompt. Another eval run is unnecessary, because wiring in the fold already took the route out of the router and the deletion touches only code that no model could reach.

**Is it worse by a single rep, on a task the fold should not touch, with no cause in the trace?** The result is unclear. Recommend more reps, as "When a result is unclear" in `SKILL.md` describes.

**Is it close, or worse on a few tasks?** Read those traces. The kit lists four usual causes:

- a skill description that does not trigger
- a rule that was dropped
- a tool that returns too little
- the main agent answering a neighbour's question with a tool it just gained

`/claude-api hillclimb` can iterate on the skill and tool descriptions against the eval. Recommend the fix, and if the person agrees, make it and rerun as the next variant.

**Is it still worse?** Recommend reverting. The subagent stays, and its verdict changes to `as-tool`. Record the tasks the fold lost on, since that list is useful to whoever tries again after a model upgrade.